Rafael, an operations manager, finished a prototype of an internal approval tool and told two colleagues to take a look. Neither can open it. He was about to email screenshots and collect feedback in a spreadsheet.

Nothing is broken. Designs in Claude Design start private to the person who made them. To let others in, Rafael clicks "Share" and chooses who can open the design and what they can do. People he shares with can view, comment on, or edit it.

Two limits apply. Sharing settings can't be changed in the Claude app for iOS and Android, so he needs Claude on web or desktop. Editing by two or more people at the same time is also still basic and may not work reliably.